**SOAPS and HAPP**

SOAPS and HAPP are the two examples of guided annotation frames that the social studies reference of Anthropic's `k12-lesson-differentiation` skill accepts as scaffolds for students below proficiency level. SOAPS stands for Source, Occasion, Audience, Purpose, Subject. HAPP stands for Historical context, Audience, Purpose, Point of view. The skill attaches one condition under its rule R4: a frame comes pre-structured with prompts, and it does not come with pre-filled answers.